System-prompt roles are descriptions of who Claude should act as, written in the system prompt of a Claude API request. Their job is to focus behavior and tone on the developer's use case. On current Claude models, including Claude 4.6 and later models and Claude Haiku 4.5, length is not required: even a single sentence makes a difference. "You are a helpful coding assistant specializing in Python." is a complete example of such a role.